Retry logic for classifier refusals doesn't have to live in application code. If the goal is to have a declined request run on a second Claude model, the Claude API can do that work, provided two things are true: the refusal came from a safety classifier, and the developer put `fallbacks` in the request, either as `"default"` or as a list of one to three models. Without that field no retry takes place, whichever beta was sent. This capability is server-side fallback, available in beta under `server-side-fallback-2026-07-01` on supported models such as `claude-sonnet-5-5` and `claude-opus-5`.